Three colleagues at a fitness streaming company each have a question. The retention lead wants to hear from members who quit, the sales director wants to know why a corporate deal fell through, and the designer wants to learn where newcomers get stuck.

All three match typical uses named in the Claude marketplace listing for Perspective AI, a connector that lets Claude design and launch AI-moderated customer interviews. For the retention lead, the listing names exit interviews with customers who cancelled, with the fixes ranked by revenue at risk. For the sales director, it names win/loss interviews with recent buyers and lost deals. For the designer, it names onboarding and activation research with new users. Each colleague describes their question to Claude, which can then design the study, write the interview guide and launch it.